Claude Whiteboards became available in beta on November 10, 2026, according to an entry in Anthropic's Claude changelog on claude.com. The entry is titled "Claude Whiteboards is now available in beta" and carries the Beta label. It describes the feature as one shared board where a team and Claude brainstorm together, after which the board can be turned into a doc or a deck or taken into another tool.